**I've got a big refactor coming up across several repos. Am I right that the Sourcegraph plugin for Claude Code is meant to help gauge the impact before I touch anything?**

You are. The plugin's marketplace listing names assessing the impact of refactors before making changes as one of its uses. The listing gives four others as well: exploring unfamiliar codebases, tracing how symbols are used across repositories, investigating incidents through commit history, and auditing code for security patterns. Cross-repository symbol tracing is closely related to your case, since it shows where the code you plan to change is used. These uses are the listing's own description of what the plugin's search, code navigation and analysis tools support.